**Rename, tag, fork: must I tell the TypeScript Agent SDK which project the session lives in?**

No, the session UUID is enough. `renameSession()`, `tagSession()` and `forkSession()` each take an optional options object with a `dir` field, which is the path of the project directory. The field defaults to `undefined`, and when you leave it out the function looks through all project directories to find the session.

If you know the project, you can name it:

```typescript
import { renameSession, tagSession, forkSession } from "@anthropic-ai/claude-agent-sdk";

async function organize(sessionId: string) {
  const dir = "/path/to/project";
  await renameSession(sessionId, "Search bug", { dir });
  await tagSession(sessionId, "bug", { dir });
  return forkSession(sessionId, { dir });
}
```

The options object comes third for rename and tag, and second for fork.